A fixed 610 tokens accompany a Claude Opus 5.6 request that offers shell commands with `tool_choice` at `auto`: 285 for the tool use system prompt the Claude API adds for any tool, and 325 for one tool's definition. That tool is the bash tool. Its definition is 325 input tokens on Claude Mythos Preview and Claude 4.7 and later, but 81 fewer (244) on Claude 4.6 and earlier. The variable part comes on top, from large file contents, error messages and stdout/stderr output.